**New to this. Can I set up Enterprise Frontier Safeguards alone, or do I need to pull in other people?**

Three roles are involved in Enterprise Frontier Safeguards (EFS, in beta) on Claude Platform:

- **A cloud admin** runs a setup file that comes from the Claude Console. The file creates the bucket and a key and gives Anthropic access, for either Amazon S3 or Google Cloud Storage.
- **An Organization Admin** works in the Claude Console to connect the bucket, turn on EFS for each workspace, and attach any key.
- **Your reviewers** review Safety Cases.

The first two roles carry out the setup. The reviewers' work comes afterward, so identify them during planning too.